# Audit exercise: are all the workspaces named in your AWS KMS key policy?

An AWS KMS policy for a customer-managed encryption key (CMEK) can name the Claude workspaces it covers. An omission causes a different problem depending on the situation, so audit for all three.

**Requests in a working setup.** A policy that lists workspaces but not the current one produces the 400 error `cmek_key_disabled`. It is the third of four causes to check, after a disabled key and removed Anthropic access (your provider's setup page shows the access needed), and before an IP condition that blocks Anthropic's outbound IP addresses. Two limits apply once access returns.

**Attaching on Claude Platform on AWS.** If the policy lists workspaces, the workspace must appear in each list. A workspace that hasn't been created can't be listed, so create it without the key and then add it to the policy.

**Replacing a policy on a key that already protects data.** Anthropic needs a decrypt statement covering past attachments as well as present ones. For a key with one current and one former workspace:

```json
{
  "Sid": "AllowAnthropicCMEKDecryptExistingData",
  "Effect": "Allow",
  "Principal": {
    "AWS": "arn:aws:iam::915198916910:role/anthropic-cmek-client-us"
  },
  "Action": "kms:Decrypt",
  "Resource": "*",
  "Condition": {
    "StringEquals": {
      "kms:EncryptionContext:anthropic:compartment_uuid": [
        "<CURRENT_COMPARTMENT_UUID>",
        "<FORMER_COMPARTMENT_UUID>"
      ]
    }
  }
}
```

The audit passes this item when the condition holds the compartment ID of every workspace the key is or was attached to.